Building a new plugin and tailoring one to an organization are handled by two separate skills that come in one Claude marketplace plugin. Creation from scratch belongs to `create-cowork-plugin`, and customization belongs to `cowork-plugin-customizer`. Both appear under "What's included" on the marketplace listing for the Plugin Management plugin.